**An srt Windows install that applied no profile grant**

A machine-wide deployment under a service account, an install launched with `runas` or from an administrator's elevated prompt on someone else's desktop, and a session with an undeterminable owner all have the same result in Anthropic Sandbox Runtime (srt) on Windows (alpha): the user profile is not made readable to sandboxed commands, and `profileGrant.reason` states the cause. The grant requires the installing process to belong to the person using the session. That person can fix it by installing again as themselves or by running one of these:

```
srt-win profile grant
```

```typescript
grantWindowsProfileRead({ srtWin })
```